New on a payments team, Caroline opens a cloud session at claude.ai/code, goes to her pull request's **⋯** menu in the **Changes** card, and finds that she can't turn on the option that has Claude handle failing checks. She then pastes the PR URL into a session and asks in plain words, and that request fails too.

The feature she is after is Claude Code's auto-fix, in which Claude watches a pull request and responds to CI failures and review comments. One cause matches both symptoms: PR Steward. In a repository where PR Steward works on your pull requests, the **Auto-fix** toggle is unavailable. Asking directly is no way around it for a pull request that PR Steward is watching, since a request to auto-fix such a pull request fails.

Her next step is to find out whether PR Steward works on pull requests in that repository.